**Queued work for a customer whose connection just ended**

Jobs still waiting to run on a customer's bill won't go through once that customer's Claude Platform OAuth (beta) connection has ended. The tokens issued for it stop working, with one caveat: if the customer approved the deprecated `org:billing_attribution` scope, an access token might remain usable until its expiry. The error for a job runner to handle, returned by the Claude API on requests that bill that customer, is `user_profile_billing_not_authorized`.